A crossword publisher tuned its clue-writing agent around one particular model and would sooner get no clue than one from a stand-in. Its current workaround compares model IDs after every turn and throws away mismatched replies.

A server setting replaces that code. With self-hosted Claude Managed Agents on the `anthropic` provider (the Claude API), the server by default lets another Claude model answer a request that a safety classifier declines, except for agents that pin a region. Setting `inference.model_fallback` to `false` and applying the change allows only the models that the agents name. From then on, a declined request ends the turn with a refusal, which is what happens with every other provider, so the app should handle refusals.

One follow-up belongs in the team's migration notes. Only `anthropic` accepts this setting, so it must be removed before switching to `bedrock`, `vertex`, `foundry`, or `gateway`.